The `n` request field, which asks for a number of completions, must be exactly 1 in Claude's OpenAI SDK compatibility layer. Sending 2, 5 or any other value returns a 400 error, unlike the many unsupported OpenAI fields that the layer simply ignores. The response side matches this rule: when OpenAI SDK code calls a Claude model through the layer, `choices[]` always has a length of 1.